An equity research analyst wants to improve a set of task instructions in Anthropic's financial services repository. He finds what appears to be the same file in two places, once inside an agent's folder and once inside a folder for his business area, and isn't sure which to change.

In anthropics/financial-services, skills are edited in `vertical-plugins/`, which holds the sources. The `skills/` folder inside each `agent-plugins/<slug>/` directory contains bundled copies. After editing the source, he propagates the change into the agent bundles:

```
python3 scripts/sync-agent-skills.py
```

The second step matters because `scripts/check.py`, which the repository's CLAUDE.md says to run before committing, fails if any `agent-plugins/<slug>/skills/` copy has drifted from its `vertical-plugins/` source. Editing only the bundled copy, or skipping the sync, leaves the two out of step.